Someone in a gardening-app team's chat shared a link to an online write-up of a plant-care research agent, and it matches what the team wants. Retyping its contents as answers to setup questions feels like wasted effort to the developer assigned to build it.

Claude Managed Agents, the hosted product where Anthropic runs the agent loop, can be onboarded from an existing web page. The developer puts the page's address right after the subcommand:

```
/claude-api managed-agents-onboard https://...
```

The page named by the URL replaces the interview. Without it, the bare `/claude-api managed-agents-onboard` would open by asking for a description of the agent and what kicks it off. A URL is one of two things that can follow the subcommand. The other is a quickstart template name, such as `deep-researcher`.